The `client_credentials` grant is a machine-to-machine OAuth flow in which a token is issued with no user involved. Claude's connector authentication doesn't support it for remote MCP servers. The consent-gated alternative is Anthropic-held client credentials (`oauth_anthropic_creds`): the developer supplies a client ID and secret, Anthropic uses them only for token exchange on behalf of consenting users, and each user goes through the standard OAuth consent screen.